`Person::fromArray(json_decode($block->text, true))` converts a streamed Claude API response into a typed object in the Anthropic PHP SDK. Here `Person` stands for a `StructuredOutputModel` class and `$block` is the text block of the message that `MessageAccumulator` assembled. The inner call decodes the block's JSON into an associative array, which is what the `true` argument asks for, and the static `fromArray` method builds the object from that array. This manual step is needed since `parsedOutput()` is `null` on an accumulated message.